Cooks using a kitchen-display assistant mid-service can't wait for a third attempt. When Claude Opus 5.5 refuses and the discounted retry on Claude Opus 4.8 is rejected because of its token, the screen shows nothing. The developer wants the saving when possible and an answer regardless.

Fallback credit, in beta on the Messages API, has a redemption mode for that: `best_effort`. A token sent as a plain string returns a 400 error when it fails. Send an object in place of the string, and a failed token no longer blocks the retry; the answer is served at the normal price. In the Python SDK:

```python
response = client.beta.messages.create(
    model="claude-opus-4-8",
    max_tokens=1024,
    cache_control={"type": "ephemeral"},
    messages=messages,
    fallback_credit_token={"token": token, "mode": "best_effort"},
    betas=["fallback-credit-2026-07-01"],
)
```

`token` comes from the refusal's `stop_details`. Afterward, `usage.fallback_credit` shows `redeemed` if the credit applied.